Rolling back to the old certificate authority (CA) on a Claude Enterprise MCP tunnel can leave traces of the new one. A proxy, including one on an added host, might go on serving a certificate that the new CA issued. If that is possible, the list of expected CAs in the tunnel check gets the new CA's fingerprint as well, before the Owner compares the list with **Certificates**.